Oksana's help-desk bot works until someone searches for a ticket that does not exist. The search helper replies with a blank string, and the next request to Claude is rejected.

The cause is a rule of the Anthropic Messages API: it rejects empty text blocks. Her search helper is a Model Context Protocol (MCP) server, and her TypeScript client copied its blank text straight through. The MCP client tutorial for TypeScript (TypeScript MCP SDK 2.0.0 or higher) prevents this by filtering the converted tool result before it is sent:

```typescript
content = content.filter(
  (block) => block.type !== "text" || block.text !== "",
);
```

`content` is the array of Anthropic text and image blocks built from the MCP result. Image blocks pass the filter because their type is not `text`, and text blocks pass only when they hold something. Oksana runs the filter after converting all the blocks.